# Worked example: a Cowork project's GitHub files after an import to the organization's server

Dana's company deploys Claude Desktop with its own model provider, has set up the GitHub connector, and has the project coordinator off (with it on, projects have neither **GitHub** nor **Sync now**). On her Cowork project's page she added files, chose **GitHub**, and picked a branch and files from two repositories, `handbook` and `templates`. Claude Desktop copied the text files among them to her computer.

Her work is then imported to the organization's server.

**`handbook` goes across.** Nobody changed these copies, so they arrive on the server as ordinary files.

**`templates` stays behind.** Not all of its copies fit, so they remain on her computer, and Claude Desktop names the repository. Copies are also held back and named in two other cases: when the project has been shared there, and when Claude Desktop signs in to the server with a shared key and not as the user. Had there been no import at all, both sets would have stayed on the computer without Claude Desktop saying so.

**Getting `templates` onto the server.** Dana checks whether the server offers the repository under **GitHub** in projects. It does, so she adds it there. Otherwise she would have uploaded the files she needs.

**Cleaning up `handbook`.** She wants current versions, so she adds `handbook` on the server too. The copies that arrived with the import are still in the project, and **Sync now** doesn't update those. She deletes them from the project.